A software tester likes to know exactly which operations an add-on exposes before he connects it. He is thinking of linking his own medical and insurance records to Claude and wants the complete list by name.

Flexpa's listing in the Claude marketplace shows 18 tools for the Flexpa connector for Claude:

`fhir_read`, `find_in_record`, `get_allergies`, `get_care_team`, `get_claims`, `get_coverage`, `get_document_content`, `get_documents`, `get_financial_summary`, `get_health_summary`, `get_immunizations`, `get_labs`, `get_medications`, `get_patient`, `get_problems`, `get_procedures`, `get_visits` and `get_vitalsigns`.

Sixteen of the names begin with `get_`, and the other two are `fhir_read` and `find_in_record`. FHIR is the format of the single normalized record that Flexpa returns after the user authorizes access. The listing also states that Flexpa never writes to the user's record and that the user can revoke access at any time.